Seeing a region name in the URL does not mean a Claude request on Amazon Bedrock (`bedrock-runtime`) has lost its dynamic, global routing. This cURL target names `us-west-2` in the host and still reaches a global endpoint:

```text
https://bedrock-runtime.us-west-2.amazonaws.com/model/global.anthropic.claude-opus-5-6/invoke
```

The same holds in Python, where the client may be created as `AnthropicBedrock(aws_region="us-west-2")` for a global call. In both cases the deciding element sits in the model ID: the `global.` prefix.